A supervising partner, Walter, is reading a memo drafted with one of Anthropic's Claude for Legal plugins. Some case citations name a database beside them and others carry a bracketed word. He needs to know which ones to check hardest.

The markings show where each citation came from. In the Claude for Legal plugins, a citation that arrives through a research connector, such as CourtListener or Trellis, is tagged with its source. A citation that comes from model knowledge alone is flagged `[verify]`.

A third signal sits above the deliverable. If no research tool is connected at all, the reviewer note there records that sources weren't verified, so the reader knows to check. Walter reads that note first and then works through the `[verify]` flags. The whole memo remains a draft for attorney review, and a lawyer takes professional responsibility for anything that leaves the building.